`process_query()` handles each query in the Python tutorial client for the Model Context Protocol (MCP), which uses the model `claude-haiku-5-5`. The query is added to the conversation, and the conversation goes to Claude together with the tool descriptions. Claude decides which tools to use, if any. The client executes the requested calls through the MCP server and sends the results back. These steps repeat while Claude keeps asking for tools, for at most `MAX_TOOL_TURNS` rounds. Claude then gives a natural language response, which the client displays.